Three jobs fall to the code execution tool on Claude Platform, and it supports each one by running code. The first is data analysis, such as totaling the columns of a sales table. The second is file generation, where the code produces a file as its output. The third is iterating on a solution, meaning that Claude runs code, revises it, and runs it again. The code is Python or Bash, executed in a sandboxed container.